# Design note: what a cached Claude conversation holds fixed

Our tool-using assistant relies on prompt caching in the Claude API, which pays off only while each request begins with the same bytes as a recent one. We monitor it with cache diagnostics, which compares consecutive requests and returns a `cache_miss_reason.type`. Each rule below corresponds to a type that we want to avoid.

**One model per conversation.** The cache is kept per model. If our router, an A/B test or a fallback selects a different `model` midway, diagnostics reports `model_changed`. A conversation that starts on `claude-opus-5-6` stays on `claude-opus-5-6`.

**One tool list, in one order.** Adding a tool, dropping one or reordering the `tools` array produces `tools_changed`. So does serializing a tool's `input_schema` JSON in a way that varies between runs. We send the identical list each turn, in a fixed sequence, with schema keys sorted.

**History only grows.** When model, system and tools agree but an earlier item in `messages` has been edited, moved or deleted, the type is `messages_changed`. Truncation causes it, and so does re-serializing assistant turns or `tool_result` blocks differently on resend. Our store appends and never rewrites, and it replays assistant `content` and tool results exactly as they were.

**Prompt-affecting parameters are chosen once.** We set `tool_choice`, `thinking`, `context_management`, `output_config`, `output_format` and the active `anthropic-beta` headers at the start and leave them unchanged until the cached conversation ends. A change to any of them has no dedicated type and shows up as `unavailable`. Should `unavailable` persist, the on-call engineer falls back on the manual prompt caching troubleshooting checks.